**An MCP server turned down the protocol version my client requested. How can the client find out which versions would work?**

Read the `data` in the error. Under the Model Context Protocol (MCP) specification version 2026-07-28, a server refuses an unknown or unsupported version with `UnsupportedProtocolVersionError` (code -32022), and its `error` object must include `data` of the shape `{ supported: string[]; requested: string }`. The `supported` array lists the versions the server supports, while `requested` holds the version your client asked for.

```json
{
  "jsonrpc": "2.0",
  "id": 1,
  "error": {
    "code": -32022,
    "message": "Unsupported protocol version",
    "data": {
      "supported": [
        "2026-07-28",
        "2025-11-25"
      ],
      "requested": "1900-01-01"
    }
  }
}
```

In this example the client requested `1900-01-01`, and the server supports `2026-07-28` and `2025-11-25`.